**Needing a specific tool call with well-formed arguments, without forcing it**

Say an inventory assistant used `tool_choice: {"type": "tool", "name": "..."}` to trigger a stock lookup, and it now runs on a Claude model that returns a 400 for forced tool use. Two needs remain, each with its own Claude API answer under `tool_choice` `auto`. To get the lookup called, name it in a `user` message and have the code verify that the call happened. To make sure the arguments match the tool's schema, turn on strict tool use.